**When too many very large requests are running**

Chat requests and token-count requests can be turned away by the Claude for Government gateway while too many very large requests are underway at once. Members working in Claude Code don't have to resend anything themselves, because Claude Code handles the retry. The gateway's reply in this situation is status `429` together with `Retry-After`, a breaking change that arrived in release 2026.11.06.1.